A deputy general counsel at an energy retailer has put off deciding on a proposed rule while she waits for input from the business, and she wonders whether anything will nudge her before time runs out. The `comments` skill in the regulatory-legal plugin of Anthropic's claude-for-legal repository defines two reminders. The first comes 14 days before the comment deadline if the decision is still "undecided". The second comes 3 days before the deadline if it remains undecided, and it carries elevated urgency. Both depend on the undecided status, which fits the skill's concern that a deadline could pass with no logged decision. She resolves the status by recording filing, not-filing or waived:

```
/regulatory-legal:comments --decide CMT-001
```